**Q: I keep hearing about something called Medkit from an Anthropic hackathon. What is it, and who's behind it?**

Medkit is a learning tool for medical residents or junior doctors. It simulates real-life patient encounters inside a gamified medical clinic. Its creator is Bedirhan Keskin, a physician-turned-software engineer based in Istanbul, who built it using Claude Managed Agents and won first place in Anthropic's virtual Built with Opus 4.7 Claude Code hackathon. Keskin described the problem this way: "When you're alone in an emergency department with 50 patients waiting and you realize there are cases you never practiced in medical school, you end up practicing them on real patients in real time."